A game developer is heading to the couch and wants the desktop PC to sit ready so he can give Claude Code work from his phone. He has no need to type anything at the PC itself.

Server mode of Claude Code's Remote Control fits this. In the project directory he runs:

```bash
claude remote-control
```

The alias `claude rc` does the same thing. The process stays running in the terminal and waits for remote connections. It displays a URL for connecting from another device, and pressing spacebar shows a QR code for quick access from the phone. While a remote session is active, the terminal shows connection status and tool activity.

Claude runs locally throughout, so the PC has to stay on and the `claude` process has to keep running. He needs a Pro, Max, Ultra, Team, or Enterprise plan, because API keys are not supported.